Imagine fixing a customer-managed encryption key whose Claude API workspaces then see no requests for two days. Anthropic waits about a day after the last refusal for a successful use and then gives up, so the recovery notice might never be sent. Confirm the repair directly by repeating key validation and the workspace checks. Idleness hides failures as well, since a refusal is visible only when a request uses the key. The organization webhook events (beta) at risk are `external_key.recovered` and `external_key.failed`.